**The `deniedModels` wording of Claude Code's default-model error**

`deniedModels` is a deny list in an organization's managed settings for Claude Code. When it blocks the model that the Default option resolves to, switching to Default fails and the session keeps its current model:

```text
Can't switch to the default model: your organization's managed settings block it (claude-opus-4-6) in "deniedModels", and none of the models they allow can be used as the default instead. Ask your administrator to update "deniedModels" or "availableModels".
```

Run `/model` and pick a model your organization allows by name, or ask your administrator to update `deniedModels` or the `availableModels` allowlist.